**Paused turns in Message Batch results**

*We use Resumable Messages inside batches on the Claude Message Batches API. Our usual habit is to collect results whenever someone gets around to it. Any catch?*

There is one, and it concerns timing. With Resumable Messages, a result of type `succeeded` isn't always a finished turn. It can be a paused turn, which you still need to resume. The resumption token for that turn can expire soon after the batch ends, so collecting results late may cost you the chance to continue.

Watch for the batch's `processing_status` to become `ended`, then go through the `succeeded` results, check each one for a pause, and resume any paused turn promptly.